**My helper scripts were written for Python 3.12 on an ARM laptop with 32 GB of memory. What changes when they run in Claude's sandbox?**

Several things differ. Claude's code execution tool runs in a Linux-based container designed for code execution with a focus on Python. The interpreter is Python 3.11, and the architecture is x86_64 (AMD64), so check your scripts against that version and architecture.

Resources are also smaller than your laptop's. The container has 5 GiB of RAM, 5 GiB of workspace storage and 1 CPU, and the workload has to fit within those. Dependencies matter too: the container has no internet access, so only its pre-installed libraries are available.